**Collaborate and background app (Zoom App types)**

Collaborate, in the Zoom plugin's In-Meeting Apps guide, is the Zoom App type described as a shared state app. Three key APIs are listed for it: `startCollaborate`, `connect` and `postMessage`. The background app type is different in that it runs without visible UI, and its key APIs are given as events and REST API calls. The guide belongs to the Zoom plugin under `partner-built/zoom-plugin` in Anthropic's `knowledge-work-plugins` repository.